A compliance officer at an investment firm learns that staff have begun working with Claude and asks where a record of what they typed and what came back will end up. Anthropic's guide "The AI investment firm" lists "Everything is recorded" among its controls. Prompts and responses go to the firm's compliance archive, and the guide names two routes for getting them there. The first is the firm's own cloud logging. The second is Anthropic's Compliance API, which is available on Enterprise plans. The officer's practical next question is which route the firm will use, and the plan matters to the answer, because the Compliance API route carries the Enterprise condition. On either route the destination is the same archive, and both the prompt and the response are sent.